**`usage.iterations` on a turn served by several models**

`usage.iterations` covers all the models that served a turn when the Claude SDK automatically resumes it under Resumable Messages (beta). It matters because `usage` has two meanings. Normally `usage` is the total of the turn, across the requests that the SDK made to resume it. If more than one model served the turn, however, `usage` covers only the last one.